**MCP transports for local and remote servers**

The Model Context Protocol (MCP) uses different transports, meaning ways of carrying communication with a server, depending on where the server runs. Local servers use Stdio transport, which provides minimal overhead. Remote servers use Server-sent events (SSE) and Streamable HTTP, which maintain persistent connections. Anthropic gave this breakdown in its October 31, 2025 article on MCP, saying that MCP uses efficient protocols.